**`workflows` in `multiagent_20261001` (Claude Managed Agents)**

`workflows` determines whether an agent can start workflow runs. It sits in the `multiagent_20261001` configuration of the Claude Managed Agents Create Agent request (`POST /v1/agents`, beta, header value `managed-agents-2026-04-01`) and defaults to enabled. Every run follows a plan, which is a program that the agent writes. A plan can use predefined agents, meaning the saved agents in `predefined_agents`, and inline agents, which the plan defines itself and which are not saved.

```json
{
  "multiagent": {
    "type": "multiagent_20261001",
    "workflows": {"type": "enabled", "predefined_agents": ["<agent-id>"]}
  }
}
```